**The Claude's access table and GitHub repository grants in Claude Tag**

The **Claude's access** table on a channel's page in the Claude Tag admin settings shows whether a GitHub repository is granted to that Slack channel. Open it at `claude.ai/admin-settings/claude-tag` by choosing the **Channels** tab under **Claude's access** and selecting the channel. A repository counts as granted when it appears in the table, whichever way it got there: added on the channel's page, inherited from the channel's workspace or the **Slack** page, or held by a bundle (a group of access items) that applies to the channel.